New values for `system` or `tools` take effect in a message thread (beta, Claude Messages API) only through a new thread: a create request holding the full conversation and the updated fields. On some models this has a side effect. With Claude Fable 5.2, Claude Mythos 5.2, Claude Fable 5.1, Claude Mythos 5.1, Claude Opus 5.6, Claude Opus 5.5, Claude Sonnet 5.6, Claude Sonnet 5.5 and Claude Haiku 5.5, the `thinking` and `redacted_thinking` blocks from earlier turns become invalid, so the create request can return a 400.